**Claude Tag reports repeated API server errors**

Ten minutes after asking Claude in Slack to compile customer feedback, Jordan, a support team lead, sees this in the thread:

> I hit repeated API server errors. I'll retry automatically in about 2 minutes — no need to do anything. Mention me to retry sooner.

Jordan's first thought is to start the compilation over by hand. There's no need. In Claude Tag, the Claude app that teams mention as `@Claude` in Slack, this message means the API serving the session returned repeated errors. The work isn't lost.

Jordan has two options. The first is to do nothing and wait, because the message promises an automatic retry. The second, useful if the summary is needed for a meeting soon, is to mention `@Claude` in the same thread, which retries sooner.